**Q: After switching our invoice extractor to structured outputs on the Claude Messages API, I deleted my own JSON checks. If a reply ever misses the schema, will the API tell me?**

It can, depending on the model. Structured outputs and strict tool use both work against a schema that you supply, and in rare cases a response doesn't match it. Models later than Claude 5.5 can report the mismatch through `stop_reason`, the field on every successful response that says why generation ended. The value to look for is `schema_enforcement_failed`. It arrives in a successful response body, so watching for HTTP errors won't catch it. When your extractor sees that value, throw the response away, and leave any tool calls in it unexecuted.